**Who reviews the code that Claude writes**

A reviewer with a fresh context, a security-focused prompt, and a single instruction to find problems has no stake in how the code was first written. It begins from the diff, as a Claude call distinct from the instance that made the change. Claude Code's security-guidance plugin runs its end-of-turn review and its commit review this way, so the writing instance never grades its own work. The plugin's remaining layer, the check on each file edit, uses no model at all and relies on deterministic string matching. Independence does not guarantee that every issue is found.